**Remove the second tunnel client: the first recovery step**

**Remove the second tunnel client** opens the recovery from a failed Docker Compose connect token switch on a Claude Enterprise MCP tunnel. The second client is the extra container started to read the new token, and `$NEW` holds its ID. The step has two commands, run in this order in the shell used for the switch:

```bash
docker logs "$NEW"
docker rm -f "$NEW"
```

The first shows the cause of the failure. The second removes the container and runs only after you have read the cause.